**Zero session counts in project-scoped rows**

When all counts under `chat_cowork_unified_metrics.sessions` read 0 in a Claude Enterprise user activity report scoped to one project, the cause is that sessions are not measured per project. Such rows contain only each member's claude.ai chat activity inside the chosen project. The request also has to omit `group_by[]` and any `rbac_group_id` filter, since neither can accompany project scoping. This behavior comes from the `project_id` dimension of `filter[]` on List User Activity, the Claude API's beta endpoint `GET /v1/organizations/analytics/users`, which requires the `read:analytics` scope.